The `/compliance-check` skill in Anthropic's Legal Productivity Plugin carries an explicit notice that it assists with legal workflows but does not provide legal advice. According to that notice, the compliance assessments it produces should be reviewed by qualified legal professionals. The skill also warns that regulatory requirements change frequently, so a user should always verify the current requirements with authoritative sources.